An engineering lead, Samir, has one sprint for client sign-up on a new MCP authorization server. Unknown apps will connect to it, and he must choose which method to build first.

The Model Context Protocol proposal SEP-991, created 2025-07-07, shows the direction its authors chose. Its specification change was to add Client ID Metadata Documents as a SHOULD and to change Dynamic Client Registration (DCR) to a MAY. The first method uses an HTTPS URL as the client ID, pointing to a JSON metadata document. DCR has clients send metadata to a register endpoint just in time. The authors considered Client ID Metadata Documents the better default when client and server have no prior relationship.

That favors building metadata document support first and treating DCR as optional. Samir should verify the levels in the current MCP specification and its changelog, because SEP-991 doesn't reflect later changes.